The message "Error: Step 2 must be completed before Step 3." appears when the intervention sections of a protocol are requested before the protocol foundation is done, and the step exits after showing it. Two conditions are checked: the `step_2_status` value in `waypoints/02_protocol_metadata.json` has to be "completed", and the file `waypoints/02_protocol_foundation.md` has to exist. These instructions to Claude form the first action of Step 3 in the clinical-trial-protocol skill from Anthropic's anthropics/healthcare GitHub repository.